Sofia understands the general ideas behind working well with AI, yet on Monday morning, facing her graphic design students, she can't see what to do differently. She also knows the students notice how she uses these tools and tend to copy her.

"AI Fluency for educators" on Claude Academy was built around her question: how can I apply the AI Fluency Framework to my personal teaching practice? The framework's 4Ds are Delegation, Description, Discernment, and Diligence. In the course, AI serves as a thinking partner for three jobs: enhancing course design, creating coherent learning materials, and developing authentic assessments. Participants learn to do this work while modeling responsible AI collaboration for their students, which speaks to Sofia's awareness that her class is watching how she works.